A report line of the form "member: spend of cap" needs three values per Claude Enterprise member: the user ID, the spend so far in the period, and the cap, which is null when the member is unlimited. The Spend Limits API returns them as `scope.user_id`, `period_to_date_spend` and `amount` on rows whose `scope.type` is `"user"`. The Python method that produces those rows is `client.beta.organization.spend_limits.effective.list`.

```python
client = anthropic.Anthropic()

for row in client.beta.organization.spend_limits.effective.list(
    user_ids=["user_01AbCdEfGh", "user_01JkLmNoPq"], limit=100
):
    if row.scope.type == "user":
        cap = row.amount or "unlimited"
        print(f"{row.scope.user_id}: {row.period_to_date_spend} of {cap}")
```